**Q: Listing Safety Cases with my Console Admin API key gives me a 404. Yesterday, with a different paste of the key, it was a 401. How do I tell whether it's my key or our account?**

Work through it in order. On Claude Platform, a 401, 403, or 404 from the list call of the Safety Cases API (in beta, part of the Compliance API) means that this key can't list Safety Cases.

1. Confirm that the request carried the whole key.
2. Create another Console Admin API key and repeat the request with it.

The result with the fresh key answers your question. A 200 means the new key can list Safety Cases. A 403 or 404 with the new key means the Safety Cases API isn't available to your organization.